A computational biologist at a biotech startup has preprocessed his cells and now needs to fit a model that predicts their direction of change. He also wants a way to check how training went. The veloVI reference in the scvi-tools skill of Anthropic's bio-research plugin, in the knowledge-work-plugins repository, lays out the steps for veloVI, a deep learning approach to RNA velocity.

```python
scvi.model.VELOVI.setup_anndata(
    adata,
    spliced_layer="spliced",
    unspliced_layer="unspliced"
)

vae = scvi.model.VELOVI(adata)

vae.train(
    max_epochs=500,
    early_stopping=True,
    batch_size=256
)

vae.history["elbo_train"].plot()
```

The `setup_anndata` call registers the data and names the layers holding spliced and unspliced counts. The next line creates the model as `vae`. Training uses a maximum of 500 epochs, early stopping and a batch size of 256. Plotting `vae.history["elbo_train"]` is how the reference checks training.